`anthropic.BetaManagedAgentsURLMCPServerParams` is the Go SDK's beta type describing one MCP server for a Claude Managed Agents agent. An entry is filled with a `Name` and a `URL`, and it carries no credentials, since those are kept in a vault that the session attaches. A slice of these entries becomes the `MCPServers` field of `anthropic.BetaAgentNewParams`, the parameter struct for `client.Beta.Agents.New`.

```go
agent, err := client.Beta.Agents.New(ctx, anthropic.BetaAgentNewParams{
    Name:  "GitHub Assistant",
    Model: anthropic.BetaManagedAgentsModelConfigParams{ID: "claude-opus-5-6"},
    MCPServers: []anthropic.BetaManagedAgentsURLMCPServerParams{{
        Name: "github",
        URL:  "https://api.githubcopilot.com/mcp/",
    }},
})
```